A usage report for a construction-estimating assistant counts tool calls per supplier, yet every call lands in an "unknown" column. The developer's parser looks for one field name on every block it sees.

The MCP connector (beta) on the Claude Messages API, which reaches remote Model Context Protocol servers, names the server differently depending on the object. The block that records a call, `mcp_tool_use`, uses `server_name`, next to `id`, `name` and `input`:

```json
{
  "type": "mcp_tool_use",
  "id": "mcptoolu_014Q35RayjACSWkSj4X2yov1",
  "name": "echo",
  "server_name": "example-mcp",
  "input": { "param1": "value1", "param2": "value2" }
}
```

Two other objects use `mcp_server_name` instead. One is the `mcp_toolset` sent in the request's `tools` array. The other is the `mcp_tool_listing` response block, which records a server's tools under the `mcp-client-2026-09-15` or `mcp-client-2026-11-21` beta header. The report should check `type` first and read `server_name` when counting calls.